# From Source Inventory to Report: A Sequence in modernize-preflight

The code-modernization plugin's `modernize-preflight` command runs a series of checks on the legacy code in `legacy/$system` and then reports. Three stages are followed here.

**Stage one: taking inventory (Check 4, Source completeness).** Because a dependency map is only as good as what the tree contains, the command looks for includes that are referenced but missing (copybooks, headers, unresolved imports), counting them and naming the top ones. It also looks for deployment and config descriptors, for data definitions such as DDL, schemas, record layouts and ORM mappings, and for binary-only artifacts, meaning load modules, jars and DLLs without source.

**Stage two: gathering extras (Check 5, Optional context).** Two questions are asked. Is production telemetry available, through a connected APM MCP server or through batch logs and runtime exports? If so, the `assess` command can use its runtime overlay. Is `legacy/$system` under git with real history? Change frequency sharpens risk ranking.

**Stage three: writing it down.** After the remaining checks, the results go to `analysis/$system/PREFLIGHT.md` in this order:

1. the Answers section and the Check 6 scope finding, placed first because downstream commands, `brief` above all, read those two;
2. a table with one row per check, giving ✅ / ⚠️ / ❌, what was found and the fix for anything not green;
3. a Ready / Ready-with-gaps / Not ready verdict for each command.

The table is printed in the session as well. The run closes with the single most important fix, if anything is red, and points to the next command:

```
/code-modernization:modernize-assess $system
```